**I didn't attach any data and Claude filled in success rates for my grant chart. Can I trust them?**

Trust them to different degrees depending on the funder. When Claude populates a grant options chart in Claude.ai without an attached spreadsheet, the success rates are roughly right for major federal mechanisms. They are less certain for foundations that don't publish their rates.

Use the chart to see the shape of the decision, and check it against your own understanding of the field. Before you write an application, confirm that grant's dot on the program's own page. To base the chart on your real pipeline, attach a sheet with amounts, rough success rates and deadlines.